Thinking, tool calls, tool results, and output all draw from the same pool when an agent on the Claude API works under a task budget (beta, header `task-budgets-2026-03-13`). A developer sizing that pool therefore counts large tool results along with the text the model writes. An agent on claude-opus-5-6 that may spend 80,000 tokens on all four together across its agentic loop is configured like this in Python:

```python
output_config={"task_budget": {"type": "tokens", "total": 80000}}
```

The pool size is the `total` field, and the `type` field accepts only the value `"tokens"`.